**Q: With Text Completions I always put my system prompt at the top of the prompt string. Do I do the same thing in the Messages API?**

No, the two APIs handle it differently. The Messages API takes the system prompt in the `system` parameter of the request. The Text Completions API is the one that places it inside the prompt text, before the first `\n\nHuman:` turn:

```
Your system prompt here\n\nHuman: Your question here\n\nAssistant:
```

When moving to the Messages API, that leading text goes into `system`. This comparison comes from a reference answer in the evaluation set of the Claude Cookbook "Retrieval augmented generation" guide, published in July 2024.